Priya is building a phone app that lets yoga instructors sign in with their Zoom accounts. Her app creates a random secret before sending the user off to log in, and she wonders where to keep it until they return.

That secret is the `code_verifier` in PKCE (Proof Key for Code Exchange), an OAuth 2.0 extension for clients that cannot safely hold a client secret. The PKCE guide in the Zoom plugin's OAuth skill (`partner-built/zoom-plugin` in Anthropic's knowledge-work-plugins GitHub repository) says to store it securely, since the app must present the original value at the token exchange.

For mobile apps, the guide names secure storage: Keychain on iOS and EncryptedSharedPreferences on Android. On a server, the verifier goes in the session:

```javascript
req.session.pkce_verifier = code_verifier;
```